A developer at a coworking space operator renews an access token by hand whenever the room-booking agent gets locked out of its tool service, which signs in with OAuth.

Self-hosted Claude Managed Agents can store and refresh those tokens. For a Model Context Protocol (MCP) server that uses OAuth, the tokens go in an `mcp_oauth` vault credential, and the self-hosted server needs two things. The first is encrypted storage: it refuses the credential unless it has an encryption key or a secret manager, and the Kubernetes and Docker Compose installs set the key. The second is access to the token endpoint, whose exact hostname must be in `mcp.allowed_hostnames`:

```yaml
mcp:
  allowed_hostnames:
    - mcp.example.com
    - auth.example.com
```

Without the token endpoint's entry, the server can't refresh the access token, and the agent loses access when it expires.